**Our forum's comment volume keeps climbing, and finance is asking why we'd send every comment to a large Claude model. Is that a fair objection?**

It is. For content moderation, the amount of data you process should drive the model decision, because you pay for the tokens of every comment you check. When cost is a concern, a smaller model such as Claude Haiku 5.5 is an excellent choice for its cost-effectiveness.

Anthropic's estimate for a platform with 1 billion 100-character posts a month shows how much volume matters: about $3,610 USD per month on Claude Haiku 5.5, against $180,500 USD on Claude Opus 5 or Claude Opus 4.8. Those numbers are estimates, and your actual costs might differ, so work out your own post count and length before you commit.